Five Claude model families can be asked for US-only or global inference. Haiku contributes `claude-haiku-5-5`. Sonnet covers `claude-sonnet-4-6`, `claude-sonnet-5`, `claude-sonnet-5-5` and `claude-sonnet-5-6`. Opus covers `claude-opus-4-6`, `claude-opus-4-7`, `claude-opus-4-8`, `claude-opus-5`, `claude-opus-5-5` and `claude-opus-5-6`. Fable covers `claude-fable-5`, `claude-fable-5-1` and `claude-fable-5-2`, and Mythos covers `claude-mythos-preview`, `claude-mythos-5`, `claude-mythos-5-1` and `claude-mythos-5-2`. The Messages API parameter for this choice is `inference_geo`, which needs Claude 4.6 or later and produces a 400 error on older models.